`RUNBOOK.md` for the Meeting SDK React Native skill, part of the partner-built Zoom plugin for Claude, describes its own status in a short note. The skill's entrypoint is `SKILL.md`, and the runbook is a recommended operational convention rather than a required skill file. The same note warns that SDK and API names can drift by version, so current names should be validated against the docs or raw-docs before release.